A crossword-construction tool lets people log in with their Claude accounts, and the roadmap adds a billing option to the same app. The developer has the login launch checklist taped to his monitor and plans to follow only that.

If the option is Linked billing, the checklist changes. An OAuth app that offers Linked billing alongside Sign in with Claude (beta) is tested and published through the Linked billing process. The sign-in rules don't go away, though. The **Test users** list still holds up to 10 people, redirect URI changes on a live app still follow the domain rules, and a new homepage hostname still limits sign-in to test users until Anthropic approves it.

Client type matters too. Only a confidential client, an app whose back end authenticates with a signed JWT or a client secret, can add Linked billing.